Where does the "work harder" setting go? The developer of a crossword-construction tool assumes it belongs inside the `thinking` object, because it affects how much Claude reasons, and searches the TypeScript autocomplete there.

In the Claude API the setting is called effort, and it lives elsewhere: in `output_config`, an object at the top level of the request, beside `model`, `messages` and `thinking`. It takes one of five values, `low`, `medium`, `high`, `xhigh` or `max`. The `thinking` object stays separate and names the thinking mode. With the TypeScript SDK and Claude Opus 5.6:

```typescript
const response = await client.messages.create({
  model: "claude-opus-5-6",
  max_tokens: 16000,
  thinking: { type: "adaptive" },
  output_config: { effort: "xhigh" },
  messages: [{ role: "user", content: "Write clues for ORBIT, LEMON and QUAY." }],
});
```

If `output_config` were omitted, Claude Opus 5.6 would run at its default of `medium`.